**What a session's cloud permissions must exclude**

Copying a snapshot, reading a disk or VM image, deploying code, executing commands on a VM, and creating, modifying, or removing VMs are all rights to withhold from any identity a Claude Code self-hosted session can use. A single exception exists: a runner deleting the VM it runs on. The restriction covers every cloud account or project where a runner, the orchestrator for on-demand runners, or the self-hosted Agent Proxy lives, and it is part of protecting that public beta proxy.